The static `::with()` method builds typed parameter objects in the Anthropic PHP SDK, including those used for Claude Managed Agents. Its required arguments depend on the SDK version. Code that calls `::with()` with no `type:` argument needs version 1.0.0 or later, since earlier versions require `type:` on most `::with()` calls. This call omits `type:` and is written for 1.0.0+:

```php
use Anthropic\Beta\Agents\BetaManagedAgentsWebFetchToolConfigParams;

BetaManagedAgentsWebFetchToolConfigParams::with(enabled: false);
```